`go install` builds the Anthropic CLI (`ant`), the shell client for the Claude API, from source. The package path includes the `v2` segment and ends in `cmd/ant`, and `@latest` asks for the newest version:

```sh
go install github.com/anthropics/anthropic-cli/v2/cmd/ant@latest
```

This route has one prerequisite, which is a Go toolchain at version 1.26.11 or newer.